**Why would a plain keyword algorithm beat embeddings at finding an exact string? That seems backwards to me.**

BM25 (Best Match 25), a popular lexical search algorithm in RAG systems, is built around the terms themselves. The Claude Academy course "Building with the Claude API" credits three behaviors for its skill with exact matches. Rare, specific terms get higher weight. Common words that add no search value are ignored. And scoring rests on term frequency, with semantic meaning left aside. Embedding-based semantic search aims at conceptual similarity, so for an ID like "INC-2023-Q4-011" it can return a related passage that lacks the string, while BM25 prioritizes passages that contain it.